Mei's company has an Opus deployment behind its internal gateway, and she wants it to appear as a clearly labeled choice in Claude Code. Her first attempt seemed to fail: she set the values while a session was open, and the menu stayed the same.

Three environment variables define a custom entry in the `/model` picker, giving its ID, display name and description:

```bash
export ANTHROPIC_CUSTOM_MODEL_OPTION="my-gateway/claude-opus-5-5"
export ANTHROPIC_CUSTOM_MODEL_OPTION_NAME="Opus via Gateway"
export ANTHROPIC_CUSTOM_MODEL_OPTION_DESCRIPTION="Custom deployment routed through the internal LLM gateway"
```

Timing explains her problem. Claude Code reads environment variables at startup, so Mei has to run these exports before launching `claude`, or restart the open session. Where `availableModels` is set, the ID must also be on that allowlist to remain selectable.